A woman who sells handmade ceramics online from Lisbon spends her mornings switching between a chat with Claude and a separate browser tab for parcels. She wonders whether her shipping provider has anything that works inside Claude itself.

If her provider is Sendcloud, it does. Sendcloud is listed in the Claude marketplace on claude.com, at claude.com/marketplace/plugins/sendcloud-mcp, under the tagline "Manage your shipping without leaving the chat." The listing describes Sendcloud as Europe's leading shipping platform and says it is trusted by 30,000+ merchants; both descriptions are the listing's own claims. On that page she finds an "Add to Claude" button, which opens in a new tab, along with a list of the tools the plugin offers.